**Q: So if my sandboxed workload grabs every tunnel slot in srt-proxy, it's only hurting itself, right? No other tenants get starved?**

Yes. `srt-proxy`, which runs the HTTP proxy of Anthropic's Sandbox Runtime with no sandboxed child, serves a single sandboxed client. An embedding host runs the workload elsewhere, such as in a VM, a container or another sandbox, and points that workload's traffic at the proxy. Because only one client is being served, a client that uses up its slots denies service only to itself. For example, a client that already holds the maximum of 256 TLS-terminated tunnels gets a 503 on its own next CONNECT.